No timer runs on the API's side when Claude calls `wait` to pause for a slow tool's result. With async tools on the Claude Messages API, waiting takes place in your application between requests. If you declared that a wait lasts at most 600 seconds, your own code must watch the clock and keep to that limit. The API's part is only to tell Claude the number, which comes from the wait tool's `max_wait_seconds` property.